Dr. Farouk, an epidemiologist, has three doubts about using AI. He has data he is unwilling to paste into a chat, he cannot tell how an answer was reached, and he suspects that delegating a long task would produce results he cannot rely on.

The Claude Academy course AI Fluency for Scientists (beta) has a stated learning goal for each doubt. First, it teaches how to get help analyzing sensitive data without sharing the data itself. Second, it teaches how to ask for answers that can be checked, with the code, the assumptions and the sources shown. Third, it teaches how to hand off a whole workflow and then test whether the result can be trusted. By the end of the course, he should be able to do all three.